`guardrail.input_tagging` is an option on Bedrock upstreams of the Claude apps gateway, added in Claude Code 2.1.316. It wraps prompts in the input tags that the prompt attacks filter of an Amazon Bedrock guardrail needs. Given the value `all_messages_and_system`, it tags the system prompt as well.